Raw seconds, copied from separate test sessions, sit side by side in a spreadsheet for an insurance-claim intake bot on the Claude API. One row looks much faster, though it ran on a different day from the current setup, and nothing shows whether answers got worse or pricier.

The options table of a measured latency-optimization search fixes the contents of its Result column. First comes the ratio to the baseline from the same pass, with its interval. Quality follows, then cost per task.

Here the baseline is the current setup, and a pass runs a set of configurations over the same tasks, interleaved, with the baseline always among them. Every measured change therefore has a baseline from its own pass to divide by. The developer replaces each raw time with that ratio and its interval, then adds quality and cost per task in the same cell.